After each tool call, Claude Haiku 4.5 and Claude Sonnet 4.5 receive an update on remaining capacity in this form:

```xml
<system_warning>Token usage: 35000/200000; 165000 remaining</system_warning>
```

The Claude API adds this tag on its own, so an application does not write it into a request and has nothing to switch on. Such API-injected tags belong to context awareness, the automatic tracking of context window space on these two models.